**Q: When I give a cloud Cowork task access to a folder, the files stay on my laptop, right? I thought Claude Desktop only read them locally.**

Not for cloud Cowork tasks. Files that Claude uses in a cloud Cowork task leave your device and are processed on Anthropic's servers.

Claude Desktop v1.24012.0 (2026-07-21) updated the folder access prompts for cloud Cowork tasks to say so. A folder access prompt is the request that appears when a task needs permission to use one of your folders. If you see that note in the prompt, it describes what happens to the files Claude uses once you allow the folder.